An engineer adding chat to a travel-booking site has found the Amazon Bedrock name for Claude Opus 5.5 and is about to call the `bedrock-runtime` endpoint. A colleague's working code has an extra word in front of the name, and she wonders whether she needs it.

She does. The `bedrock-runtime` endpoint takes an inference profile ID, which is the base model ID with a prefix such as `global.` or `us.` placed before it. For her model, one such ID is:

```text
global.anthropic.claude-opus-5-5
```

The same step applies to models from before the Claude 4.6 generation, whose IDs include a date. Calling Claude Haiku 4.5 there means adding an inference profile prefix to `anthropic.claude-haiku-4-5-20251001-v1:0`. Prefixes are listed per model, so she should look up her model among the API model IDs for Claude on Amazon Bedrock (`bedrock-runtime`).